**Q: How do I run a shell command from inside a Claude Code slash command, and can it use the filename I type after the command?**

Write the bash execution inline as an exclamation mark followed by the command in backticks. It can include a positional argument such as `$1`. The `/test-file` example in the plugin-dev plugin's command-development skill (anthropics/claude-plugins-official) starts like this:

```markdown
---
description: Run tests for specific file
argument-hint: [test-file]
allowed-tools: Bash(npm:*), Bash(jest:*)
---

Run tests for $1:

Test execution: !`npm test $1`
```

With the usage `/test-file src/utils/helpers.test.ts`, the path is the first argument, so it fills `$1` in the `npm test` call. The frontmatter names that argument with `argument-hint: [test-file]` and scopes Bash to npm and jest.